**Scheduled tasks off for the whole organization**

If Claude Code cloud scheduled tasks, which are in research preview, are switched off for your Team or Enterprise organization, editing your local configuration won't bring them or the `/schedule` command back. On versions earlier than v2.1.227 the symptom looked different: the command was still listed, but claude.ai refused the task once Claude attempted to create or run it. The fix belongs to an Owner, who can go to **Organization settings > Capabilities > Remote sessions** and enable the toggle named **Scheduled tasks**.